**Mobile push notifications in Claude Code Remote Control**

Mobile push notifications let Claude reach your phone while Remote Control, the feature that connects the Claude mobile app or claude.ai/code to a Claude Code session on your machine, is active. A push can arrive when a long-running task finishes or when Claude needs a decision from you. You can also request one directly in your prompt, for example:

```
notify me when the tests finish
```